A flake cluster on one runner class is the root cause in a made-up incident thread about a `ci-flaky-test` alert. The fictional on-call engineer reaches that finding in steps: scoping failures by pipeline against the day before, reviewing the timeline of releases and recent merges to `ci/` paths, and reading one failure log in full instead of only its summary. The fix is recorded as "skip + capacity note", and the thread closes at the +19m mark with metrics back at baseline. This sample is a test fixture, not a real event, stored in the anthropics/oncall-kit GitHub repository as `test-fixtures/corpus/threads/INC-2007.md`.